**Upgraded projects**

Upgraded projects are claude.ai projects that were moved to the new projects experience. A Usage and Cost Analytics API report grouped by project can list such a project under two IDs, which means a single project can occupy two rows. Account for that before you charge costs back, so that a project's spend isn't read from just one of its rows. Grouping by project is a beta feature for Claude Enterprise organizations with access to project tags.